`defaultState` is an enum field on a `managedMcpServers` entry in Claude Desktop on 3P. It decides whether that MCP connector starts on or off for each person. Its values are `on` and `off`, and leaving it unset means `on`. The field is a starting point and not a restriction, because each user can turn the connector on. An administrator who needs to withhold a connector removes it or blocks its tools with `toolPolicy`.

```json
"defaultState": "off"
```